Nightly, a real-estate portal rewrites thousands of listing descriptions with Claude Opus 5.6. The bill and the run time have both crept up, and the developer is preparing to migrate the job to a different model and retest every prompt.

A smaller change comes first. Effort is the Claude Platform control over how many tokens Claude spends on a response. It trades depth for speed and cost while the model stays the same. Effort also changes how readily and how deeply Claude thinks, meaning the reasoning it does before answering, and all of that thinking is billed as output tokens whether or not it is shown.

She lowers effort for the routine rewrites. If answers to harder requests turn shallow, she raises it for those. In Managed Agents, effort is set on the agent's model.